An illustrator living outside the United States had her portfolio page removed from a hosting service, and she asks her lawyer which court she would be agreeing to face if she contests it. The takedown skill in Anthropic's claude-for-legal ip-legal plugin addresses this in its list of §512(g)(3) elements for a DMCA counter-notice.

In that list, the subscriber, meaning the person whose material was removed, must consent to the jurisdiction of the federal district court for the district where the subscriber's address is located. A subscriber outside the US consents instead to any district in which the service provider may be found, which is the illustrator's case. The subscriber must also accept service of process from the person who provided the notification or that person's agent. The skill's pre-delivery gate words the consent differently, referring to the claimant's judicial district.